**Why would having Claude write a script to call my tools work any better than plain tool use? It sounds like an extra layer.**

The approach draws on a strength Claude gets from being trained on large amounts of code. In programmatic tool calling on the Claude API, your tools are presented as callable Python functions within a code execution container. Composing tools then becomes ordinary programming: chaining calls, looping over items and branching on a condition are Python control flow, where otherwise they would be a series of round trips through the model.

Take a budget check across 20 employees. The traditional approach needs 20 separate model round trips, while a single script can run all 20 lookups. The feature needs code execution tool version `code_execution_20260120` or later.